A heading missing from a generated table of contents may be a custom heading style without `outlineLevel`; headings must use the built-in `HeadingLevel.*` values, and custom styles need that property to show up. The built-in styles leave other gaps: they set no font, no `before` or `after` spacing and no `keepNext`. Each level in use (`title`, `heading1`, `heading2`…) therefore gets all of these in `styles.default`, including a font when the document already has a default one and spacing values even when they are 0. Anthropic's docx skill gives this guidance for docx-js, the `docx` package on npm.